**Error hunt: find the faults in this Claude memory tool reply**

The memory tool lets Claude 4 and later models request operations on files under `/memories`, which the developer's application then runs. In Anthropic's customer service example, a user asks for help with a ticket, and Claude's first move is this `tool_use` block, with an `id`, the `name` `"memory"`, and an `input` holding `command` and `path`:

```json
{
  "type": "tool_use",
  "id": "toolu_01C4D5E6F7G8H9I0J1K2L3M4",
  "name": "memory",
  "input": {"command": "view", "path": "/memories"}
}
```

A trainee's handler sent back the faulty block below. Compare it with the call before reading on.

```json
{
  "type": "tool_result",
  "tool_use_id": "memory",
  "content": "customer_service_guidelines.xml, refund_policies.xml"
}
```

**Fault 1: the identifier.** `tool_use_id` must equal the call's `id`. The trainee copied the tool's name instead.

**Fault 2: the listing departs from the example.** A text string is the right kind of `content`, but the example's listing opens with a header, names `/memories` itself before its files, and gives a size for each entry.

**Corrected reply**

```json
{
  "type": "tool_result",
  "tool_use_id": "toolu_01C4D5E6F7G8H9I0J1K2L3M4",
  "content": "Here're the files and directories up to 2 levels deep in /memories, excluding hidden items and node_modules:\n4.0K\t/memories\n1.5K\t/memories/customer_service_guidelines.xml\n2.0K\t/memories/refund_policies.xml"
}
```

**What follows in the example.** Having seen two XML files, Claude makes a second call and views only the relevant one, `customer_service_guidelines.xml`. That file says to address customers by their first name and to use empathetic language, and Claude draws on this guidance to help write the ticket response. The second call carries its own `id`, which the second reply must repeat in `tool_use_id`.